**Getting the Sign in with Google Cloud page for Workforce Identity users**

A **Sign in with Google Cloud** page appears on first launch once Claude Desktop on 3P has received its Workforce Identity settings for Google Cloud's Agent Platform (formerly Vertex AI). The app needs two pieces of information through the managed configuration. One is the OIDC client registered in the organization's identity provider, supplied in `inferenceVertexWorkforceOidc`. The other is the workforce pool provider's audience, written as `//iam.googleapis.com/locations/global/workforcePools/POOL/providers/PROVIDER` and supplied in `inferenceVertexWorkforceAudience`.